**Q: How does Claude Code pick the AWS region for Amazon Bedrock? Mine has a typo with a space in `AWS_REGION`, and I expected a failure, but it just used something else.**

Claude Code takes the first usable value from this order:

1. `AWS_REGION`
2. `AWS_DEFAULT_REGION`
3. The `region` on your active AWS profile, read from the AWS shared credentials file first and then the shared config file, matching AWS SDK precedence
4. `us-east-1`

What you saw is expected. When a value from any of these places isn't shaped like a region name, Claude Code treats it as unset and moves down the list. A slash, dot, or space is enough to cause that. Fix the typo, then run `/status` to see the resolved region.